# One server address, written two ways

A self-hosted Claude Managed Agents server has a single address for its API and its browser console. The server serves the console there by default, and the console shows only what is on that server. It is a different product from the Claude Console at platform.claude.com, so that site is not where this console opens.

Setting up console sign-in means entering the server's address in several places, and the trailing slash differs among them. The table assumes that applications call `https://cma.example.com`.

| Use | Value | Trailing slash |
|---|---|---|
| Address that applications call | `https://cma.example.com` | No |
| Console URL in a browser | `https://cma.example.com/` | Yes |
| Second redirect URI in the identity provider | `https://cma.example.com/` | Yes |
| Allowed origin for cross-origin (CORS) requests | `https://cma.example.com` | No |

## Which application gets the values

The last two rows go on one identity provider application: the one registered so that developers can log in from a terminal. The console signs people in through that application, so single sign-on and the terminal login come first. The redirect URI is added as a second one, and it uses the server's HTTPS address.

## The easy mistake

The redirect URI and the CORS origin look alike, and pasting one value into both fields leaves one of them in the wrong form. The redirect URI ends in `/`. The origin ends at the host name.

## Confirming the result

An administrator checks the setup by using it. Open `https://cma.example.com/` in a browser, click **Continue with SSO**, and sign in through the identity provider.